**MEETING_STATUS_INMEETING in the Zoom Windows Meeting SDK**

`MEETING_STATUS_INMEETING` is the callback status that marks the point at which a Zoom Windows Meeting SDK app may use controllers such as `GetMeetingAudioController`. In the authentication guide of the Zoom plugin for Claude, it comes near the end of the flow: once authenticated, the app calls `CreateMeetingService`, joins or starts the meeting, and waits for this status. Controllers are described as safe to use only after it has arrived.